**What Claude Code does when a first attempt falls short**

A first attempt that misses the goal does not end a task in Claude Code. Claude goes back around and makes another attempt, repeating until the work is both complete and verifiable. Only once the prompt's goal has been met does it stop and wait for the user's next prompt. The point where this choice between finishing and retrying is made is the verify results step of the agentic loop, the cycle of gathering context, acting and checking.